# Session log: an afternoon upgrading a support bot on Amazon Bedrock

**14:05.** Our support bot calls Claude through Amazon Bedrock and needs a newer model. In Claude Code I ran the `migrate` subcommand of the `claude-api` skill, which takes a plain-language request, and I named only the target model.

**14:06.** No files changed. The scope was unclear, so the skill asked me to choose the entire working directory, a subdirectory or a list of files. It asks the same question whether the code uses the Messages API or Claude Managed Agents (beta). I could have avoided the question with:

```text
/claude-api migrate everything under src/ to the latest Claude Opus model
```

I chose `src/`.

**14:10.** Ahead of any edit, each file was classified as a caller, a model definer or an opaque string reference.

**14:20.** Model IDs were swapped, and every change came with an explanation of what and why. The Bedrock IDs kept their `anthropic.` prefix, since the skill preserves platform-specific formats. It also skips changes for features that are unavailable on partner-operated platforms. Swaps work in all supported languages and include typed SDK constants, such as `Model.CLAUDE_OPUS_4_8` → `Model.CLAUDE_OPUS_5_5`.

**14:35.** Two prompts were flagged as possibly behaving differently on the new model: one limits answer length and one says when to call a tool. Subagent and instruction-following prompts are the other two kinds the skill flags.

**14:40.** The run closed with a checklist of things to verify myself. Such a list typically names integration tests, prompts that control length, and new cost and rate limit baselines, so those are tomorrow's tasks.